Noor, a clinic receptionist sorting her personal Google Drive at home, was told by a friend to switch Claude in Chrome to "Manual" before letting it clear out duplicate files. Her extension, however, still has the classic side panel, and she sees different wording.

In the classic side panel of Claude in Chrome, which is a browser extension for paid subscribers, the two choices are "Ask before acting" and "Act without asking." For a job like removing Google Drive files, Noor should use "Ask before acting." She should also read the plan that Claude presents before she approves it. The other precautions for deletions apply as well: check the list of files Claude flagged, have it move them to the trash, and empty the trash personally.